**Server-side fallback in brief: field, beta, limits**

Server-side fallback moves the retry after a refusal from your code into the API: a refused request is tried again on another model, and one response comes back. It is in beta on the Claude API and on Claude Models on Google Cloud (Anthropic managed). You configure it with the `fallbacks` field and send the beta `server-side-fallback-2026-07-01`. Two kinds of request can't use it and return a 400 `invalid_request_error` when they set the field: batch requests and Microsoft Foundry requests.